The Activity Feed of Anthropic's Compliance API is not a complete record of Security posture attestation changes, so a missing activity does not show that nothing changed. It never adds activities later for changes from before it began recording them for the organization, or from a period when the Compliance API was off. Rarely, it misses a change of any kind. Current results come from the Security posture results endpoint, which can omit a control that an activity names.